Three `kubectl` commands (`scale`, `wait` and `delete`) stop the sandboxes in a Kubernetes rollback of self-hosted Claude Managed Agents. The first two stop the dispatcher, the component that manages sandboxes, and the third ends the sandbox pods:

```bash
kubectl -n cma scale deployment cma-dispatcher --replicas=0
kubectl -n cma wait --for=delete pod -l anthropic.com/role=dispatcher \
  --field-selector=status.phase=Running --timeout=2m
kubectl -n cma delete pod -l anthropic.com/role=sandbox
```

Repeat the set for each environment, putting that environment's namespace after `-n`.